**`medium` or `max` effort for a Claude API agent? I have one that tidies notes and one whose mistakes are expensive to fix.**

Give them different values. Effort is the parameter that balances Claude's thoroughness against token efficiency. For the note-tidying agent, start with `medium`, which is often a favorable balance:

```
output_config: {effort: "medium"}
```

The second agent matches the case for `max`, the setting to use when correctness matters more than cost:

```
output_config: {effort: "max"}
```

"Often" is not "always", so treat `medium` as a starting point rather than a guarantee for every workload. Also check effort support for the Claude model behind each agent.